In Python, a whole folder on disk can be handed to the Skills API in one argument when creating a custom skill (self-written agent expertise) for Claude Managed Agents (beta):

```python
import anthropic
from anthropic.lib import files_from_dir

client = anthropic.Anthropic()
skill = client.skills.create(files=files_from_dir("example_skill"))
```

After the call, read `skill.id` for the ID of the skill just created and `skill.latest_version_id` for its latest version. The function that turns the folder into the `files` value is the Anthropic SDK's `files_from_dir`, found in `anthropic.lib`.